A training coordinator already assigned her staff Anthropic's AI-native SDLC playbook, a blueprint for an AI-enabled software development lifecycle, and wonders whether a newer article replaces it. It does not. The authors of "The path to an AI-native SDLC" (December 17, 2026) said the original article and the free Claude Academy course remain the best place to understand the final state. The new piece goes deeper into the question they heard most often from technical and business leaders: "how do we get started?"

They gave two reasons for expanding the guidance. Anthropic had worked with more teams, differing in maturity, tech debt, budget and organizational structure. It had also launched Claude Ship and made significant updates to Claude Security, which give teams additional options from build to maintain. The coordinator can keep the playbook and course on the list and add the newer article for first steps.